Olu, an internal auditor at a construction group, has found a spreadsheet attached to one Claude chat and wants to know where else the same file appears. A colleague's tool stores only one chat per file, so its answer is incomplete.

The Get file metadata endpoint of the Claude Compliance API, `GET /v1/compliance/apps/chats/files/{claude_file_id}`, returns the links he needs. `claude_chat_ids` lists the chats the file is attached to, and `message_ids` lists the chat message IDs it is attached to. Both are arrays of strings, because one file can be referenced by multiple messages and by messages across multiple chats.

```json
"message_ids": ["claude_chat_msg_abc123"],
"claude_chat_ids": ["claude_chat_def456"]
```

This example has one entry in each array, but the tool should loop over all entries instead of keeping only the first.